An isolated workspace and a budget cap for each agent are the terms under which a firm can leave refactoring work running through the night. Many agents operate together as a fleet to carry out these overnight refactors of code. Anthropic describes the approach under the legacy modernization use case in its guide for investment firms, "The AI investment firm."